**What `events FILE` proves and what it does not read**

`events FILE` is the `axt-verify` command that takes Access Transparency events you exported from the Activity Feed. At any later date it proves that those copies remain committed in the transparency log (beta) under the log's current checkpoint. It never re-reads the feed. Keep your exports for that reason too: a retained export serves as the reference against which you compare a later re-export of the same range.